A data engineer is designing a table to store the history of jobs run in his company's self-hosted Claude sandboxes. He must decide which time columns to create and which may be empty.

The `BetaSelfHostedWork` object, the Claude API's beta representation of a work item in a self-hosted environment, gives him the list. All timestamps use RFC 3339. `created_at`, the creation time, is a plain string. The others can be null: `acknowledged_at` for acknowledgment, `started_at` for when execution started, `latest_heartbeat_at` for the most recent heartbeat, `stop_requested_at` for when a stop was requested, and `stopped_at` for when execution stopped. Those columns should allow nulls. The object also carries `metadata`, a map of user-provided key-value pairs with string values associated with the work item, which needs its own storage.